**I'm fairly new to this and poking around the `anthropic_beta_agents` data source. I assumed the default permission policy for MCP tools would be a nested object with options like `always_ask`, rather than a plain string. Did I get that right?**

Yes. In the Anthropic Terraform provider's `anthropic_beta_agents` data source, `items.tools.mcp_toolset.default_config.permission_policy` is a nested attribute, described as the permission policy for tool execution. It has three read-only nested attributes: `always_allow`, `always_ask` and `auto`. The schema lists no fields inside any of the three, so it shows nothing further to read beneath them. Its parent, `default_config`, is the resolved default configuration for all tools from an MCP server. The provider, installed as `anthropics/anthropic`, is in public beta.